**Anything in the Expo plugin's listing besides the EAS skills?**

Yes, two further items. On the Expo plugin's page in the Claude plugin marketplace, the "What's included" part shows `PostToolUse` and `UserPromptExpansion` in a separate list below the six EAS skills (`eas-app-stores`, `eas-hosting`, `eas-observe`, `eas-simulator`, `eas-update` and `eas-update-insights`). `PostToolUse` carries a short description, "Runs after a tool call." `UserPromptExpansion` appears by name only, with no description beside it. Neither item has the "EAS service (paid)" label that begins each of the six skill descriptions, and the listing does not say what the Expo plugin does with either one.